An architecture studio wants clients to join Zoom calls from inside its Unreal walkthrough, and the art director is already sketching branded meeting controls. Priya, the developer, has to decide what to settle first.

The first step of the Meeting SDK Unreal preflight runbook, part of the Zoom plugin in Anthropic's knowledge-work-plugins repository, is to confirm the integration surface. Priya should verify that the project is a Meeting SDK embed path for Unreal, and not one that relies only on a REST `join_url`.

Next comes the interface. The runbook advises choosing the default/full UI first and moving to a custom UI after joining and starting meetings is stable, so the branded controls wait until then. It adds that wrapper platforms, namely Web, React Native and Electron, require extra runtime and bridge checks.